**Q: I'd like an "undo last prompt" button, but I'm worried a rewind would throw away messages my app never saw. Does the Python Agent SDK help with that?**

Yes, through two truncating-resume options that version 0.2.137 of the Claude Agent SDK for Python added to `ClaudeAgentOptions`. A truncating resume continues from an earlier point and discards later entries. `resume_session_at` forks a session at an earlier transcript entry. `resume_drops_turn` is the safeguard: it validates that only entries from a specific turn are discarded. Used together, they let you rewind safely to before the last prompt without silently dropping unobserved messages.